Microsoft Foundry identifies Claude models from before the 4.6 generation by an ID that has no snapshot date. Two other platforms do the same: Claude Platform on AWS and Amazon Bedrock (`bedrock-mantle`). This differs from the Claude API, where such models have dated IDs like `claude-haiku-4-5-20251001`. Each of the three platforms has its own model table, and that table gives the ID to use there.